**Q: If a customer disconnects their Claude Console organization from my app while a Claude call is still running, who pays for that call? And how quickly does the cutoff happen?**

The customer pays for it. Under linked billing, which is in beta, calls that are already running when the link ends will finish and are billed to the customer. Unlinking usually stops new calls within about 10 seconds.

After that point, customer-paid requests for that customer are refused with a 403 error, and Anthropic doesn't notify your app of the unlink. Show the customer a clear message and give them a way to link again.